**Q: I have a score per test case. How do I get one number for the whole prompt?**

Average the scores across all test cases. Claude Academy's Claude with Amazon Bedrock course does this in a Python function, `run_eval(dataset)`. It relies on `run_test_case`, which runs the prompt on one case, grades the output and returns a dict containing `"score"`:

```python
from statistics import mean

def run_eval(dataset):
    results = []

    for test_case in dataset:
        result = run_test_case(test_case)
        results.append(result)

    average_score = mean([result["score"] for result in results])
    print(f"Average score: {average_score}")

    return results
```

The function prints the average and returns the individual results. That average is a concrete metric for tracking the prompt's performance over time.